`/api/meeting/:parentUUID/state` is the backend GET endpoint in the Zoom plugin's cross-room sync example for breakout rooms. It is keyed on `parentUUID`, the original meeting's UUID. The handler finds every room stored with that `parentUUID`, merges the rooms' `state` objects into one with `reduce` and object spread, and returns the result as JSON.

```javascript
app.get('/api/meeting/:parentUUID/state', async (req, res) => {
  const rooms = await db.find({ parentUUID: req.params.parentUUID });
  const aggregated = rooms.reduce((acc, room) => {
    return { ...acc, ...room.state };
  }, {});
  res.json(aggregated);
});
```